`agent_011CYm1BLqPXpQRk5khsSXrs` is the sort of value you need when starting a session with a Claude API agent, and the agent's Markdown file doesn't contain it. Look it up by file path in the lockfile, `claude-lock.json`, written by `ant apply` (`ant` CLI 1.30.0 or later):

```json
"./agents/summarizer.md": {"kind": "agent", "id": "agent_011CYm1BLqPXpQRk5khsSXrs", "version": "1", "hash": "d23251c8d99b3613a64f3f8d87f5fad4", "stamp": "1"}
```

To learn where that agent lives, read the top-level `origin`: `base_url` (such as `https://api.anthropic.com`), `organization_id`, and `workspace_id` (`wrkspc_...`). Beside `origin` sits the number `"version": 1`, separate from the agent's own `"version": "1"`.